Earlier work in a conversation, such as a list of five experiments, stays available when you keep returning to the same chat on claude.ai. This happens because the entire chat is read again by Claude each time. Once a conversation becomes very long, the behavior changes, and a summary of the earlier parts is what Claude works from.